**Request/response flow of an HTTP MCP server**

An HTTP (REST API) MCP server, one of the Model Context Protocol server types supported in Claude Code plugins, follows a short flow according to the plugin-dev mcp-integration reference. Tool discovery is a GET request that finds the available tools. Tool invocation is a POST carrying the tool name and parameters. The response is JSON containing results or errors. The interaction is stateless, so each request is independent of the others.